`asyncio.wait_for()` around an async `httpx` call is one way to cancel a request that runs too long in a hand-written Python poll loop for Claude Managed Agents events. A watchdog thread is another. In both cases, track `time.monotonic()` at the loop level and break or cancel when a single request exceeds your time budget. Here `fetch_page()` stands for your own async request to `GET /v1/sessions/{id}/events`:

```python
deadline = time.monotonic() + 60
while time.monotonic() < deadline:
    remaining = deadline - time.monotonic()
    page = await asyncio.wait_for(fetch_page(), remaining)
```